**Sampling in Next Token Prediction**

Sampling is the part of Next Token Prediction that explains why a generative AI model can answer an identical request differently. Next Token Prediction means writing an answer word by word based on what tends to follow what. If the exact same request for specific facts is run again in a fresh conversation, some details may stay consistent while others change. Claude Academy's AI Capabilities and Limitations course attributes that variation to sampling at work.